The `ant` CLI authenticates customer-owned storage requests from your environment variables. To set up a Google Cloud Storage bucket through the Claude Platform Admin API, under the Enterprise Frontier Safeguards beta, put an access token with the `org:admin` scope in `ANTHROPIC_AUTH_TOKEN` and unset `ANTHROPIC_API_KEY`. Removing the key is necessary because the CLI sends the API key whenever both variables are set. The token's account must have the admin role.

```bash
export ANTHROPIC_AUTH_TOKEN="<your org:admin access token>"
unset ANTHROPIC_API_KEY
```